**Service accounts in the Anthropic Terraform provider**

The Anthropic Terraform provider, published at the source address `anthropics/anthropic` and in public beta, manages an Anthropic organization and Claude Managed Agents resources as code. One of its resources is `anthropic_service_account`. It represents a service account, which is a named non-human identity inside the caller's Anthropic organization.

The model behind the resource is narrow. A service account is a pure identity, made of a name and an organization. Authorization lives on whatever references the account, and those references are federation rules.

The smallest working configuration is a single argument. The provider's documentation gives this example, in which `ci-deploy-bot` is a sample name:

```terraform
resource "anthropic_service_account" "example_service_account" {
  name = "ci-deploy-bot"
}
```

That `name` argument, a String, is the only one that the resource requires. It is a slug identifier, so it is built from lowercase letters, digits and hyphens. The sample `ci-deploy-bot` fits the rule because it contains only lowercase letters and hyphens. The name must also be unique within the organization. An attempt to use a name that duplicates another one there returns 409.

The provider is beta pre-release software, and Anthropic notes that breaking changes may require updates to a configuration as development continues.